# Specification: an outbox for background job events

A worker runs video transcodes that Claude starts through a custom async tool on the Claude Messages API. The worker can emit several events before Claude responds again, so an outbox decides which `tool_result` blocks enter `messages`.

**Terms.** A running result has `status: "running"`. A final result ends the call. A progress update is a running result sent after the first one.

**Constraint.** Two results for one call need a response from Claude between them, or the API returns the 400 error `each tool_use must have a single result`. Back-to-back progress updates break this rule. So does omitting a response from `messages` because it was empty or `max_tokens` truncated it.

**Collapse rules.** When a new result arrives and an older one for the same call has no response after it:

| Older result | Newer result | Outbox action |
|---|---|---|
| First running result | Final | Keep only the newer one, in place of both |
| First running result | Running | Remove the newer one and send its output after Claude's next response |
| Progress update | Either | Emit one block with both outputs and the newer `status` |
| Final result | Either | Discard the newer one |

For example, "40% encoded" (a progress update) followed by "Finished: clip.mp4" (`"completed"`) becomes one block with both lines and `status: "completed"`.

**After completion.** A final result closes the call for good. If the worker emits a thumbnail URL after a call had a running result and then a final one, sending it returns `was sent after the call ended`. The outbox drops the event. Claude never receives dropped output, so the outbox stores it where a later tool call, such as one to our status-reporting tool `get_job_status`, can return it.